**The four restrictions in `/claude-api latency-optimize`**

Making a Claude application faster involves tradeoffs, so the `/claude-api latency-optimize` workflow frames the work around four restrictions. Can cost per task go up? How much can quality drop? Which latency metric matters most? Which requests, by percentile, should get faster?

The cost restriction has three levels. "No extra cost" is the default and holds total cost per task at or below today's figure. "Up to double today's cost" allows the total per task to rise as long as it remains within twice today's. "No cost limit" makes latency the priority, whatever each task ends up costing.

Quality is judged with the project's eval, meaning the set of scored tasks the team uses to check answers. The default is "No drop". Under it, every change that fits is tested, and a change is kept only when it scores at least as well as the current setup on the eval, with allowance for normal run-to-run noise. The alternative is "Allow a quality drop", which also retains faster changes that score lower, as might happen with a smaller model or a lower effort level. In that mode the score and time of each change are reported beside today's, and the developer chooses what to apply.

The last two restrictions define the wait being shortened. The metric is either time to last token or time to first output, and the percentile is p50, p90 or p99. When a developer has not mentioned slow outliers, a deadline or a target, the workflow assumes the typical wait, which is the median, and sets no numeric target.